A founder sends her part-time accountant a link with a short message: this payment is missing from our books. The link opens an Arbiscan page showing a single transaction, and he needs to get it recorded in TRES Finance.

The skill `tres-explorer-tx-to-ledger`, part of the TRES Finance Plugin for Claude Code, adds a blockchain explorer transaction to the TRES Finance ledger. One case it is meant for is when the user provides a URL from a blockchain explorer, a site for looking up transactions. Its description names Etherscan, Polygonscan, Arbiscan, Basescan, Snowtrace and BscScan and ends that list with "etc.," so those six are examples. Since Arbiscan is among them, the accountant can paste the founder's link into Claude Code and ask for that transaction to be added to the TRES Finance ledger.